Fast rejection is how an administrator should block the hosts that supply JavaScript libraries to artifacts in Claude Desktop and claude.ai, such as `cdnjs.cloudflare.com` or `unpkg.com`. Configured this way, a request for a blocked library fails at once. The same approach is advised for the Google Fonts hosts. The library-dependent parts of the artifact still won't work, because a blocked library has no fallback.